**The `ntn_` prefix marks a REST API token**

`ntn_` is the prefix of a Notion integration token, which authenticates requests to Notion's REST API. It will not work as a Claude Managed Agents vault credential for the Notion MCP (Model Context Protocol) server at `mcp.notion.com`. A vault is where Managed Agents keeps the credentials used to authenticate MCP servers, and hosted MCP servers typically require OAuth bearer tokens, which come from a different auth system than a service's native API keys.